`CMA_SCHEDULER__SANDBOX_CLAIM`, known in the settings file as `scheduler.sandbox_claim`, takes one of two values on a self-hosted Claude Managed Agents server. Under `immediate`, the default, a worker can start a session's sandbox as soon as the session is created, which gives the first tool call the shortest wait. Under `tool_call`, the worker can start it at the session's first tool call that needs the sandbox. A session that never makes such a call then uses no sandbox.